**Q: I'm filling in a feature comparison table for Claude Platform. What goes in the effort row for model coverage, zero data retention and HIPAA?**

For coverage, write "select models." The effort parameter, which controls how many tokens Claude spends on a response, isn't available on every Claude model. Supported examples include Claude Opus 5.6, Claude Sonnet 5.6 and Claude Haiku 5.5, and the exact list varies by platform and API.

For zero data retention (ZDR), effort is eligible, with the caveat that restrictions apply to Covered Models. Include that caveat in the cell. For HIPAA readiness, effort is eligible as well.